**Q: I added a GitHub repo to my Claude project a while back, and we've merged a big refactor since then. Anything I should do before asking Claude for a new analysis?**

Yes, sync the repository first. For a repository added to a Claude project with the GitHub integration, the recommended practice is to refresh the GitHub sync periodically. Two moments matter most: before a new analysis and after major changes to the repository. Your situation matches both. To do it, open the project, find the repository in your project knowledge (the background documents that the project's chats share), and select **Sync now**. That fetches the latest changes from GitHub, so Claude has the refactored code when you ask your questions.